**Repeat-safe requests in the Plugins API**

Repeat-safe requests in the Plugins API for Claude Enterprise organizations are the ones you can send again after a `500` (internal error), a `503`, or a response that never arrived. They are reads, marketplace validations, changes to the served version (the plugin version that members receive), writes that set an installation setting (who can use an organization-owned plugin), and writes that set a marketplace's default installation setting. Repeatability depends on the request, so uploads, plugin deletions, and installation-setting removals follow different rules.